An educator whose students are more experienced can present the AI Fluency Framework as a pair of nested processes, one strategic and one tactical. Teaching it this way reflects the complexity of the real world, a benefit shared with the non-linear approach of moving flexibly between competencies. Claude Academy's course on teaching AI Fluency names this nested presentation the two-loops approach.